A research computing lead wants to know which scientists go beyond conversation with Claude: who has work passed on to more specialized helpers, and who launches jobs that run remotely. So far she has been asking around at group meetings.

On an Enterprise plan, the Claude Enterprise Admin API reports both per member. She calls `GET /v1/organizations/analytics/users` and reads two fields in the `science_metrics` object. The first, `delegation_count`, is the number of delegations in Claude Science sessions, where a delegation is a handoff to a specialized agent. The second, `remote_compute_job_count`, is the number of remote compute jobs launched from Claude Science sessions. She should note that use of the Claude Science plugin in Claude adds only to active member, session and skill counts; other counts cover only the standalone app, which has closed.